**Trusting the issuer means trusting every app behind it**

An issuer identifies an Okta authorization server, not an individual application. Ten service apps (Okta's machine-to-machine applications) under the same server present tokens with the same issuer, so the issuer alone cannot tell them apart. In Workload Identity Federation for the Claude API, a federation rule that names no subject accepts all ten, plus any app added later by a team with registration rights, and each could receive an Anthropic token. The omission that opens this hole is leaving `subject_prefix` out of the rule's `match` block.